**Organization-owned configuration that outlasts a Slack workspace**

Disconnecting a Slack workspace from Claude Tag deletes its scopes, with their instructions and bundle bindings. A binding is the attachment of a bundle to that workspace or one of its channels, and the attachment is all that goes. An admin can still add the same item to other workspaces and channels, because ownership lies with the Claude organization. The items that survive this way are bundles.